**How do I delete a single range from Claude's IP allowlist? I can't find a per-entry call.**

You remove a range by omitting it. `POST /v1/organizations/ip_allowlist` (Admin API, beta) replaces the whole list and requires two fields: `ip_ranges`, with every range the list should hold, and the `ip_ranges_version` from an earlier read. In Python:

```python
import anthropic

client = anthropic.Anthropic()
current = client.beta.organization.ip_allowlist.retrieve()

client.beta.organization.ip_allowlist.update(
    ip_ranges=[r for r in current.ip_ranges if r != "203.0.113.0/24"],
    ip_ranges_version=current.ip_ranges_version,
)
```

Build the payload carefully. Whatever you leave out is removed, deliberately or not, so a single request can block your users and your other systems. Adding works the same way: send the existing ranges plus the new one.